Finding a trend in payroll or people data without exporting it or switching tools is the use case that one Claude marketplace listing describes. A user puts a question in natural language, has a custom report built, or has a chart created, and looks for trends and insights in the result. These claims come from the listing for the Gusto plugin, which connects Claude to the user's Gusto account.